# created_by in Get Chat Project Usage

`created_by` identifies the user who created a chat project in each row from the Claude API's Get Chat Project Usage endpoint (Claude Enterprise plan, `read:analytics` key scope). It is a user object with three fields:

```json
{
  "created_by": {
    "id": "id",
    "email_address": "email_address",
    "type": "user"
  }
}
```

`id` is a tagged user identifier such as `user_...`, and `type` is always `"user"`. The whole field is null if the project was deleted before attribution was recorded, or if the creator's account no longer exists.